**Dividing the work: who does what when a team sets up Sign in with Claude**

A five-person company with a web product and a back end can split the setup of signing in with Claude (currently a beta feature) along these lines.

**The administrator** creates the OAuth app. The task calls for the Admin role in a Claude Console organization on the first-party Claude API (`api.anthropic.com`); a claude.ai organization is the wrong place. While filling in the form, the administrator selects the checkbox for the Linked Identity Terms. These govern signing in with Claude, and the acceptance is made on the organization's behalf.

**The web developer** needs the client ID, which is displayed on the new app's page. The value is public, so it can be passed along in an ordinary team message.

**The designer** supplies what goes on the **Appearance** tab. The order there is homepage first, then **Save changes**, then the logo upload.

**The infrastructure engineer** owns the app's credential. An app with a back end must be able to authenticate as itself, either with a client secret made in the Console or with a JWT signed by an identity provider. This company picks the JWT, so the engineer names the issuer that signs the back end's tokens, to be selected as **Identity provider** on the **Client authentication** tab. A new one is added with **Register a new issuer** and **Register**, or through Workload Identity Federation. AWS, Google Cloud, and Kubernetes are typical providers. If the company ran some other OpenID Connect (OIDC) provider, it could serve as a federation issuer on the condition that it allows the JWT's audience to be set.